**When one of Delight.ai's live agents misbehaves, how do the engineers work out what went wrong?**

They use a conversation debugger, an internal tool that the team built with Claude Code. Clara Park, a software engineer on Sendbird's AI/ML team, described what it does when a Delight.ai support agent has a problem in production. The tool fetches the conversation log and surfaces the agent's system prompt. It then shows expected behavior and actual behavior side by side. The team runs that analysis through Opus to pinpoint where the fix should go. Park named the debugger first among the two Claude Code-built tools she walked Anthropic through, the other being a regression testing tool.